**Q: Where does Anthropic think lawyers' use of tools like Claude is headed? Bans, or normal practice?**

Anthropic expects it to likely follow the path of email and cloud storage: initial caution, then a reasonable-care standard, then mainstream adoption. Bar regulators first worried that sending client confidences through a third party's servers was a confidentiality problem. The consensus that emerged, through ABA Formal Op. 99-413 on email, the state cloud opinions of 2010-12, ABA 477R and the 2012 amendments to Model Rules 1.1 and 1.6, let lawyers use those technologies with reasonable care in selecting and supervising the vendor. Anthropic sees ABA Formal Op. 512 (2024) as part of the same arc for generative AI. This is the company's expectation as of June 2026, not legal advice.